Init comes first, then join, media and leave, with cleanup last: this is the order in which the lifecycle is re-tested when upgrading the Flutter Zoom Video SDK. The sequence is written as `init -> join -> media -> leave -> cleanup` in step 3 of the five-step upgrade checklist that the Zoom plugin, in the GitHub repository anthropics/knowledge-work-plugins, gives on its Version Drift troubleshooting page.